`ModelContextProtocol`, the MCP Go SDK, the MCP PHP SDK and the `mcp` gem are the Model Context Protocol (MCP) libraries behind the client-side MCP helpers in four Anthropic SDKs. Those helpers convert between MCP types and Claude API types. The official `ModelContextProtocol` package supplies the MCP client in C#. The Go helpers build on the MCP Go SDK. PHP relies on the official MCP PHP SDK, and Ruby on the official `mcp` gem:

```bash
# PHP
composer require "anthropic-ai/sdk" "guzzlehttp/guzzle:^7" "mcp/sdk"

# Ruby
bundle add anthropic mcp
```